Tomasz looks after the software at a mid-sized furniture retailer. The marketing team has asked to add a Claude plugin that reports on ads and sales deals, and he keeps an inventory of every tool and the address it talks to. He needs two entries: the name of the connecting component and its destination.

For the Windsor.ai for CRM & Pipeline plugin in the Claude marketplace, the included connector is named Windsor Pipeline, and it connects to `mcp.windsor.ai`. The address is a Windsor.ai one, which matches how the plugin works: it connects a user's CRM (customer relationship management system), ad accounts and Google Analytics 4 from Claude through Windsor.ai. Tomasz records Windsor Pipeline as the connector name and `mcp.windsor.ai` as the address.